**Updating Python code that builds its options with `ClaudeCodeOptions`**

Python programs written for the Claude Code SDK set values such as `model` and `permission_mode` through a type named `ClaudeCodeOptions`. After migration to the Claude Agent SDK, that name has to change in the import line and wherever the object is created, because v0.1.0 renamed the type as a breaking change. The replacement is `ClaudeAgentOptions`.

```python
# BEFORE (claude-code-sdk)
from claude_code_sdk import query, ClaudeCodeOptions

options = ClaudeCodeOptions(model="claude-opus-4-7", permission_mode="acceptEdits")

# AFTER (claude-agent-sdk)
from claude_agent_sdk import query, ClaudeAgentOptions

options = ClaudeAgentOptions(model="claude-opus-4-7", permission_mode="acceptEdits")
```